**My script builds Claude Desktop links with long prompts and folder paths. Any escaping rules or length limits?**

Two rules apply to `claude://` deep links, the URLs that open Claude Desktop on macOS, Windows, and Linux. First, every parameter value must be URL-encoded. A space becomes `%20`, a slash becomes `%2F`, and an apostrophe becomes `%27`, so the path `/Users/me/repo` is written `%2FUsers%2Fme%2Frepo`:

```
claude://code/new?q=Fix%20the%20failing%20test&folder=%2FUsers%2Fme%2Frepo
```

Second, prompt text passed in the `q` parameter is truncated to roughly 14,000 characters. The figure is approximate, so keep generated prompts comfortably under it. Text beyond the limit is cut off and won't reach the prompt field.